**`DELETE /files/{fileId}` and `DELETE /files/trash`**

In the Google Drive API v3, `DELETE /files/{fileId}` deletes a file permanently and bypasses the trash. Because of that, the google-drive-api skill's reference (google-drive plugin, anthropics/claude-tag-plugins) says to prefer a metadata update that moves the file to the trash:

```
PATCH {"trashed": true}
```

A separate endpoint, `DELETE /files/trash`, empties the user's trash.